**Briefing: what the `launch-demos/` directory does and does not guarantee**

*Subject.* The directory `launch-demos/` belongs to anthropics/claude-code-playground, a GitHub repository that the Anthropic DevRel team maintains. It collects demos from model launches together with their exact prompts and setup.

*Fixed for every entry.* Three properties hold across the directory:

- No entry arrives ahead of a launch. Additions happen on or after the launch day.
- The only models that entries ever reference are publicly available ones.
- Each entry follows the template file `_template/README.md`.

*Dependent on the entry.* Transcripts are handled case by case. An entry links to a transcript where one can be shared, which makes the transcript a conditional part of an entry, while the template applies to all of them.

*Not promised.* The repository as a whole is not an official Anthropic product. Its README offers entries as-is and without support, and it cautions that examples may break as Claude Code, the Claude API and the models change. It also says that nothing in the repository is best-practice canon, and asks readers to treat the contents as "here is what we did", not "here is what you should do".

*Practical reading.* Someone who checks the directory before a launch day will find no entry for that launch, and someone hoping to learn about a model that is not publicly available will find no reference to it there.